**Agent `version` on Bedrock: zero-based? Bumps on every update call?**

It is not zero-based. For a Managed Agents agent on Amazon Bedrock (beta), `version` is an int32 number that holds the agent's current version, and it begins at 1. A freshly created agent from `POST /anthropic/v1/agents` therefore comes back with `"version": 1`.

The number increments when an update changes the agent, so the trigger is a change to the agent. Two timestamps on the same object help you read it: `created_at` records when version 1 was created and is the same on every version, while `updated_at` records when the version that you are looking at was written.